**When to ask Anthropic for its Cloud Identity customer ID**

A team preparing a Google Cloud KMS key for Claude's customer-managed encryption keys (CMEK) may need to contact Anthropic for its Cloud Identity customer ID. Allowing that ID lets the key grant to Anthropic's service account go through in an organization whose policy would otherwise block it, and a project-level exception is the alternative. The policy responsible is domain restricted sharing, `constraints/iam.allowedPolicyMemberDomains`, and the issue arises only where it is enforced.